**Q: We run Claude Code cloud sessions in a self-hosted environment and baked `managed-settings.json` into the runner image. We also set policy through server-managed settings. Which one applies?**

By default, the server-managed policy does. A Claude Code cloud session in a self-hosted environment can read the managed settings file in its runner image, but it uses that file only when server-managed settings deliver no policy key. Because yours deliver policy, the file is mostly set aside. The exception is the group of keys that Claude Code reads from every admin source, which still count from the image's file.

An opt-in makes both sources apply. The `managedSourcesBehavior` key controls how managed sources combine: `"first-wins"` is the default, and `"merge"` is the opt-in.